**`poll_status` on a federation issuer**

`poll_status` reports the live state of Anthropic's JWKS polling for a Claude API federation issuer (workload identity federation). `consecutive_failures` counts fetch failures since the last success, `last_fetched_at` marks the last successful fetch, and `next_poll_at` gives the next scheduled fetch, or null if paused. It is populated on single-issuer retrieval and list responses, including archived issuers. It is typically null for inline-key issuers, which are not polled, or when status is temporarily unavailable or polling has not started.

```json
"poll_status": {
  "consecutive_failures": 0,
  "last_fetched_at": "2019-12-27T18:11:19.117Z",
  "next_poll_at": "2019-12-27T18:11:19.117Z"
}
```